**I want my loop to branch when the task budget drops below 10%. Which response field should the `if` check?**

None exists. With task budgets on the Claude API (beta, header `task-budgets-2026-03-13`), the countdown of remaining tokens is visible only to the model. Responses include no remaining-budget field, the `usage` object holds no `task_budget` information, and the SDK has no accessor for it.

Your branch has to rely on your own bookkeeping. One option is to sum token usage across the requests in your loop. The other applies when you carry a budget across compaction: pass your own figure forward in the optional `remaining` field. Treat a client-side sum as an estimate, because if you resend full history, it might differ from the budget Claude is tracking.